**Claude Code 2.1.354 on Agent Platform, Bedrock and Foundry**

Claude Code 2.1.354 changed Opus and Sonnet to 5.6 on Google Cloud's Agent Platform and in most Amazon Bedrock regions. With no quota for those models, requests fail or hang, and the fix is to set `ANTHROPIC_DEFAULT_OPUS_MODEL` and `ANTHROPIC_DEFAULT_SONNET_MODEL`. The same version made Sonnet 5.6 the default model on Microsoft Foundry. Foundry users have to either deploy `claude-sonnet-5-6` or set `ANTHROPIC_DEFAULT_SONNET_MODEL` to a model they have already deployed.